Priya is building a Django order-tracking app and asks Claude, in a session at claude.ai/code, to run the test suite. Every database test fails with a refused connection, and she assumes she has to install a database first.

She doesn't. Claude Code cloud sessions come with PostgreSQL 16 and Redis 7.0 pre-installed, but neither is running by default. Priya only has to ask Claude to start the one she needs. For PostgreSQL, Claude runs:

```bash
service postgresql start
```

For Redis, the command is:

```bash
service redis-server start
```

Her next prompt can be "start PostgreSQL, then rerun the tests." Cloud sessions are available on Pro, Max, Ultra, and Team plans, and for Enterprise users with a seat that includes Claude Code.